An architect at a hotel group is drawing up an inventory before adding Claude to three systems. The booking engine runs on bare-metal hosts with SPIRE. The guest-survey summarizer is an Okta service application. The housekeeping planner lives on a Kubernetes cluster that the team runs itself. She fears three unrelated authentication projects.

All three identity sources can be federated to the Claude API through Workload Identity Federation (WIF), which accepts short-lived identity tokens from your own identity provider.

- **SPIFFE, including SPIRE:** the booking engine presents a JWT-SVID, a signed JWT whose `sub` is its SPIFFE ID. Any SPIFFE implementation that emits OIDC-compatible JWT-SVIDs works, provided it populates `iss` and `iat`. Each SPIRE trust domain is registered as a separate federation issuer.
- **Okta:** the summarizer's service application identity is federated.
- **Self-managed Kubernetes:** the planner authenticates with projected service account tokens.